**Do I need an Enterprise plan to let Claude read my Outlook and Teams? And who actually runs that integration?**

No Enterprise plan is needed. The Microsoft 365 connector is available on all Claude plans: Free, Pro, Max, Ultra, Team and Enterprise. Anthropic hosts the integration, which lets Claude access Outlook, SharePoint, OneDrive and Teams through user-delegated permissions, meaning Claude acts with your own access.

Anthropic has also completed Microsoft's publisher verification process. That process associates Anthropic's verified Microsoft Partner Network account with the connector's applications to confirm the organization's identity. If you connect a work or school account, a Microsoft Entra Global Administrator must complete a one-time consent for your tenant first.